An email-triage product uses one helper function to build every Claude API request. Someone added a line to that helper that controls what happens to outdated reasoning. Now the simple labeling calls, which run with thinking turned off, all come back as 400 errors, and trying another model changes nothing.

The added line sets `thinking.block_binding.prefix_mismatch_behavior`, which comes with the beta header `thinking-binding-controls-2026-08-01`. It chooses the result when a returned thinking block fails the prefix check, the test that `system`, `tools`, and earlier messages are unchanged. Sending this setting while thinking is off, meaning `"disabled"` or `"between_tools"`, is a 400 error on every model. The helper should omit the setting from those calls and attach it only where thinking is on, as in this value:

```json
"thinking": {
  "type": "adaptive",
  "block_binding": {"prefix_mismatch_behavior": "drop_block"}
}
```